`session.error` is the event through which a Claude Managed Agents session (beta) reports errors. With the Python SDK, the message is read from `event.error.message`, behind a check that `event.error` is present. The conditional expression below falls back to `"unknown"` when it is missing, and the loop then ends.

```python
with client.beta.sessions.events.stream(session.id) as stream:
    for event in stream:
        if event.type == "session.error":
            error_message = event.error.message if event.error else "unknown"
            print(f"\n[Error: {error_message}]")
            break
```